**Q: I've been working with Zoom OAuth for a while, but the docs scopes confuse me. What did the file creation and file reading MCP tools need?**

The MCP error reference in the partner-built Zoom plugin for Claude (anthropics/knowledge-work-plugins) reports testing results for both tools. For `create_file_with_content`, the scope `docs:write:import` worked with user OAuth, while a server-to-server (S2S) runtime error surfaced `docs_import:write` aliasing. So the scope name you see can depend on the auth model: `docs:write:import` was the one that worked under user OAuth, and `docs_import:write` appeared in the S2S error. For `get_file_content`, the missing-scope error named `docs:read:export`.